**Q: Does Claude Code have some kind of shared team memory? I'd like all our developers working from the same knowledge, and I figured there must be something fancier than a Claude.md file.**

Currently, Claude.md files are the primary mechanism for team memory and knowledge sharing in Claude Code. More advanced team memory features are being explored, but they are not yet available, so plan around Claude.md.

You can still get organization-wide consistency from it. IT teams can inject standardized Claude.md files into the `.claude` directory on every machine, which gives all developers the same configuration. Enterprise teams often do exactly this to keep their Claude Code setups consistent.